A reviewer on a development team keeps asking the same things of each step in a forecast: what it rests on, what was chosen, what was rejected and how much it moves the answer. The report style guide of Anthropic's clinical-trial-forecast skill (anthropics/life-sciences repository) gives every stage of the narrative a fixed way to ground itself. Each stage carries exactly four bullets, one per label:

- Anchored on
- Model choice
- Why not
- Swing

The guide forbids several bullets with the same label in a row. If three trials all support one stage, the reviewer will not see three "Anchored on" bullets. When several sources anchor a stage, they go into that stage's table, and the bullet count stays at four.